Too much determinism turns an agent into a giant decision tree that tries to map every possible branch, yet certain enterprise-critical workflows must work every time, above all in highly regulated industries with low risk tolerance. Cresta's Conductor agent builder "helps discover and harden those deterministic requirements and the implementation with the flexibility to improve the overall experience." Both the view and the quotation come from Renjie Li, Engineering Lead for Cresta Conductor.